A legal intake specialist at a publishing company is forwarded a long email from a web host about a removed article, and he needs to pull out what counsel will ask for. In respond mode (`/ip-legal:takedown --respond`), the takedown skill of Anthropic's claude-for-legal ip-legal plugin begins by reading the received DMCA notice. It tells Claude to extract six things: the sender (entity, signer, address, email); the service provider, meaning the platform that gave notification; the claimed work, which is what the sender says is theirs; the content alleged to infringe, by the URLs or identifiers as the sender named them; the date of takedown or notice; and whether the notice appears to meet §512(c)(3) on its face. Missing elements are flagged because, in the skill's words, "a defective notice is not a proper notice."